Some site owners want a page to stay reachable through links while staying out of Claude's web search outputs. Visitors should still arrive from other web pages or open the address directly, but Claude shouldn't surface the content. The control that fits is the `noindex` robots meta tag, which works for every content type. It instructs the search partners that supply Anthropic with results to leave the content out of their index, so it never gets passed along for Claude outputs built on web search.